**Several tool calls in one turn: the Claude API default**

A developer who wants Claude to call two or more tools in the same assistant turn has nothing to switch on. The Claude API allows this from the start, and the behavior is called parallel tool use. It is a permission, not a guarantee, since a model may still make its calls one at a time on some prompts. The default stays in effect unless the developer sets `disable_parallel_tool_use`.